Claude for Android, the Claude app for Android devices, lets a person sign up for the Claude Pro plan from inside the app. The sign-up starts in Settings, which is opened from the bottom of the app's side menu, and it ends with payment instructions that complete the Claude Pro subscription as an in-app purchase.